Before formatting work begins on a pitch deck, the mapping of data to template placeholders gets checked in four ways: whether it is complete, accurate, logically consistent and attributed. The category names are Data Completeness, Data Accuracy, Logical Consistency and Source Attribution. Together they form the Mapping Verification Checklist, which the Pitch Agent plugin's pitch-deck skill provides in Anthropic's anthropics/financial-services GitHub repository.